**I want to see how my Claude Code mod behaves when a process it runs is slow. My stubs all answer instantly, though. Can a test fake the delay?**

Yes, with `clock.sleep` on the mock clock. A stub is the function that you pass to `on` to answer a call in Claude Code's place. Inside one, `await clock.sleep(2000)` makes that stub answer only once the test has advanced the mock clock that far. This is how a test simulates a slow model or process.

```typescript
const clock = mock.clock(on)
on('process.run', async ($, e) => {
  await clock.sleep(2000)
  return { value: { exitCode: 0, stdout: 'done', stderr: '' } }
})
```

The clock from `mock.clock(on)` in `claude-code/testing` starts at `0` and moves only when the test moves it. The stub's answer arrives once the test moves time, for example with `await clock.advance(2000)`.